Processing checks that arrived by mail, editing the details of a donation, and looking up, creating or reconciling donations are all tasks that a nonprofit can carry out from inside Claude. The plugin that provides them is Chariot, listed in the Claude marketplace, and they become available after the user connects a Chariot account.